An assay development scientist opens the standardized version of a plate run and finds every reading from every well lumped together, with some instrument settings absent from individual readings. He wants to know how the file should have been organized.

The instrument-data-to-allotrope skill in Anthropic's bio-research plugin, which converts instrument output to Allotrope Simple Model (ASM) JSON, lists both problems among its common mistakes to avoid. The first mistake is putting all measurements in one document; according to the skill, the correct approach is to group them by well or sample location. The second is missing procedure metadata, and the correction is to extract all device settings per measurement.

For his plate, that means the readings are grouped by the well they came from instead of sharing a single document, and every measurement has the complete set of device settings extracted for it.